A threefold increase in user adoption is the growth result that Anthropic reports in one of its Claude Platform customer stories, measured from the point at which the company integrated Claude. The company behind that number is Chatbase, whose AI-driven platform lets businesses automate customer support across several messaging channels.